`test_syntax` was the one failing test in Run 2 of the Claude Code Migration Kit, the C to Rust port of tinyexpr, and it failed on an error-position mismatch. Following protocol, the referee was checked first: the C binary confirmed all 14 expected error positions, which exonerated the translated test. The divergence was then traced to two port bugs. One was an identifier-start mismatch, in which the port accepted `_` where C's `isalpha()` rejects it.